**Q: What extra does Anthropic's protocol skill require if a trial has EU participants or sites?**

In that case the clinical-trial-protocol skill (anthropics/life-sciences) calls for compliance with the General Data Protection Regulation (GDPR). The sponsor and sites enter a Data Processing Agreement. Participants have rights of access, rectification, erasure (the right to be forgotten), data portability and restriction of processing. The legal basis for processing is participant consent and legal obligations such as regulatory requirements. The protocol specifies a retention period, which the skill gives per ICH-GCP as a minimum of 2 years after last approval, or longer per regulations. A Data Protection Officer is appointed if required.